**Planning memo: consolidating Claude user profile links after an acquisition**

To: Platform engineering

We have acquired a smaller company that also serves end customers with Claude. It brings several AWS accounts that call Amazon Bedrock and two Google Cloud projects that call Claude Models on Google Cloud (Google managed). We want all of them linked to our Claude API organization, the one that creates our user profiles (the per-customer profiles whose IDs go on requests). Two limits in Anthropic's Verification Portal shape the schedule.

**Limit one: existing links.** The acquired company linked both projects and some of the accounts to its own organization. The portal turns away any account or project that is already linked to a different organization, so we can't add a second link to ours. The acquired team can't clear the way either, because an account or project can't be unlinked by the customer.

**Limit two: quantity.** The portal also caps the number of accounts or projects that can be linked. Adding the inherited ones to those we already have may take us past it.

**Who resolves each.** Our Anthropic account team handles both cases: moving a link from one organization to another, and linking beyond the portal's cap. We should send one inventory that marks, for every account and project, whether it is linked today and to which organization.

**What we can do ourselves.** AWS accounts with no existing link can be linked from the portal, within the cap, and we then tell the account team which ones we linked. The exception is an account for which Enterprise Frontier Safeguards or zero data retention is wanted: its link must always start from AWS, and the account team explains how.

Until a link to our organization exists, the account or project in question sends none of our user profile IDs.